Code that looks for `advisor_tool_result` blocks finds an advisor model's guidance on the Messages API, where the beta advisor tool returns it in the response. The same code won't find it in a Claude Managed Agents session whose primary thread has consulted an advisor. In Managed Agents, where advisor support is also beta, the place to read is the session's event stream, and the advice arrives there as thread events.